**Who handles presentation and skills on the Managed Agents path**

On the Managed Agents path of anthropics/commerce-agents, the portal executes the presentation tools, which appear in the agent's manifest as custom tools, and the platform takes care of loading skills. That division explains what is missing from the MCP server the hosted merchant agent calls: it carries no presentation tools, runs with `stage_shows_preview` off, and offers no `load_skill`. `run_analysis` is also not offered. The server in question is merchant-mcp-server.